A tester on a sales-demo product asks Kofi, the developer, what the app does when the person presenting is the one sitting at that very computer. Kofi realizes his code treats every presenter the same way.

The `ScreenShareManager` example for the Zoom Video SDK on Windows, part of the Zoom plugin in Anthropic's knowledge-work-plugins repository, detects the local user's own share. Inside the `onUserShareStatusChanged` callback it gets the session with `sdk_->getSessionInfo()`, gets the local user with `session->getMyself()`, and compares that user with `pUser`, the sharing user. Here `sdk_` is the class's `IZoomVideoSDK*`.

```cpp
IZoomVideoSDKSession* session = sdk_->getSessionInfo();
IZoomVideoSDKUser* myself = session ? session->getMyself() : nullptr;
bool isMyShare = (pUser == myself);
```

When the status is `ZoomVideoSDKShareStatus_Start`, the handler does not subscribe to its own share, because the app is the one sending it:

```cpp
// Don't subscribe to our own share (we're sending it)
if (isMyShare) {
    return;
}
```